# Troubleshooting: what a Claude connector can and can't reach (Team and Enterprise plans)

Connectors let Claude read from a system such as Google Drive, Gmail, Microsoft 365, Slack or a CRM (through a custom connector) when a staff member's request calls for it. They also let Claude act in that system if the organization permits.

**Symptom: Claude can't open a Google Drive file that a colleague's Claude can open.**
Claude's view matches the user's own access. Each person signs in to Drive with their own account, so a file the staff member can't open in Drive is closed to Claude in that person's chats too. Check the person's access in Drive.

**Symptom: a connector is available, but Claude reaches nothing in it for a user.**
Availability doesn't give Claude anyone's login. Confirm that the user has signed in to the connected tool. The arrangement differs under enterprise-managed authorization, where IT authorizes a connector once for everyone.

**Symptom: Claude returns CRM records that the user couldn't see with their own account.**
Look at how the custom connector was built by the IT team or vendor. If it uses one shared login, it reaches everything that login can access.

**Symptom: Claude reads from a system but won't act in it.**
Actions depend on what Owners allow for that connector.

**Concern: retrieved content is now exposed to colleagues.**
Whatever Claude retrieves at the time of a request joins that conversation. Other staff see it only if the conversation is shared, and admins only through routes like the Primary Owner's data export. It isn't used for training by default and has the conversation's retention. The connected service continues to handle the data under its own terms.